**Handoff note for whoever picks up the EFS project next week**

You're inheriting our Enterprise Frontier Safeguards (EFS) work on Claude Models on Google Cloud (Anthropic managed). Here is where it stands.

**Status.** EFS is a beta feature for eligible organizations only. Anthropic hadn't approved ours, so I applied. Our scope is the internal support-tooling workspace, which fits the limit: internal use only, unless Anthropic approves a company to offer EFS to its customers. The feature is provided under our agreement with Anthropic (the Internal use only terms, Commercial Terms of Service and Service Specific Terms are examples).

**Leave alone.** Don't turn on HIPAA readiness for this organization, because an organization that has it can't get EFS. EFS isn't HIPAA-eligible and a Business Associate Agreement (BAA) doesn't cover it, so protected health information must never go to an EFS workspace. That data belongs in a separate organization with HIPAA readiness.

**Open decision.** We still need a cloud account and region for the Google Cloud Storage bucket, and both should be chosen before setup. EFS itself has no Anthropic fee. The cloud provider bills storage, reads, writes, key operations and applicable network transfer, and Anthropic reaches the bucket from its own regions, which can affect the transfer cost.

**Getting in.** Start in the Google Cloud console: open Claude Platform, select our project, choose **Anthropic managed**, and click **Open Claude Console**. Claude Console links land in the organization that your browser is signed in to, so do this first. Under **Settings** > **Organization**, **Google Cloud project number** must show our project's number, not its ID. A missing row probably means you're in another organization.